Some project tag keys accept any value instead of keeping a list, which is shown by `allow_any_value` being `true`. The Claude Admin API does not list or add values for a key of that kind. An attempt through Add Project Tag Value, the endpoint in beta for eligible Claude Enterprise organizations, fails with a `400` whose error code is `tag_key_not_list`. The fix happens outside the API: in claude.ai's settings, an owner can change the key into a list.